Three loads of one project from Anthropic's servers by a Claude app produce three separate activities in the Claude Compliance API Activity Feed, because repeated loads are never merged. None of the three shows that a human looked at the project; each shows only that the app retrieved it. Chats and files are treated alike. These records have types matching `claude_*_viewed`, for example `claude_project_viewed`, `claude_chat_viewed` and `claude_file_viewed`.